**We have one brand-new plugin and one that's been around for months. Same onboarding into the release pipeline for both?**

They share the ending, but the starting points differ. With the Claude Enterprise Plugins API, the new plugin goes through four one-time steps:

1. Find the marketplace to upload into.
2. Create the plugin from the first build with `POST /v1/organizations/plugins`.
3. Check that version's content scan.
4. Pin the plugin by setting its served version, so later uploads wait to be promoted.

For the existing plugin, provided it's organization-owned and in a `manual` marketplace, skip the first two. Decide which version members should get, save its ID, and start at step 3. That holds whether or not it is already pinned. Step 4 is irreversible, because a plugin can't be unpinned.